# Annotated listing: what each line does in an OpenAI Python SDK call to Claude Opus 5.6

Anthropic's OpenAI SDK compatibility layer allows this program, written with the official OpenAI SDK for Python, to get its answer from Claude.

```python
import os

from openai import OpenAI                          # A

client = OpenAI(
    api_key=os.environ.get("ANTHROPIC_API_KEY"),   # B
    base_url="https://api.anthropic.com/v1/",      # C
)

response = client.chat.completions.create(
    model="claude-opus-5-6",                       # D
    messages=[
        {"role": "system", "content": "You are a helpful assistant."},
        {"role": "user", "content": "Who are you?"},
    ],
)                                                  # E

print(response.choices[0].message.content)         # F
```

**A.** The client class comes from OpenAI's own package. The layer requires an official OpenAI SDK.

**B.** The variable holds a Developer API key from the Claude Console, replacing the OpenAI key. One case needs more than the key: for a personal or service account key scoped to the organization, each request must also carry the `anthropic-workspace-id` header. Setting it as a default header on this client is one way to attach it everywhere. The listing as shown does not send it.

**C.** This URL is the Claude API endpoint, and it directs the SDK's traffic to Anthropic.

**D.** The model name must be a Claude model, here Claude Opus 5.6.

**E.** The call closes without `temperature` or `top_p`. On Claude 4.7 and later models, Claude Opus 5.6 among them, and on Claude Mythos Preview, a `temperature` below 1 or a `top_p` other than `0.99` returns a 400 error. Omission also suits applications that rely on Claude's text watermark, because on some models a value other than the Claude API's default might produce text without it.

**F.** The reply text is read from the first choice's message.